Chat is the surface in the Claude desktop app that Anthropic's deployment guide recommends for quick exchanges, such as a question, a rewrite or a quick brainstorm. The guide's reasons are that Chat is fast, conversational and needs no setup. Its examples include reading a dense PDF and asking for the one-sentence takeaway, sanity-checking a claim ahead of a meeting, and making sense of a long Slack thread that the user walked into cold.